Grouping a week of Claude usage by `product` can yield two very different results from the beta Usage and Cost Analytics API. One has a single row per product, summing all seven days. The other breaks each product out by minute, hour or day and leaves out empty periods, so a quiet Sunday has no row. The API never picks a time split for you. You get the second shape only by setting `time_bucket_width` to `1m`, `1h` or `1d`, along with `ending_at`.